**`ClaudeSDKClient.stop_task()`**

`stop_task(task_id)` stops a background task that is currently running in a Python Agent SDK session. It is an async method of `ClaudeSDKClient`, takes the task's ID as a string, and returns `None`. After the call, a `TaskNotificationMessage` whose status is `"stopped"` follows in the message stream that the client receives.

```python
async def stop_task(self, task_id: str) -> None
```